More than two systems in an incident's explanation is the threshold at which an oncall handoff gains a diagram. Boxes and arrows trace four things: what broke, what that failure hit, what the user saw, and what recovered it. The diagram goes out as a separate message carrying a caption of one line. This instruction to Claude, for what it calls a mechanism flow diagram, comes from the template of the `oncall-handoff` skill in the claude-tag-oncall plugin from Anthropic.